Dispatchers at a courier company ask why some of the routing agent's actions went straight through while others waited. The developer has been guessing from the time gaps between events.

Claude Managed Agents (beta, header `managed-agents-2026-04-01`) records the answer. Whatever the permission policy, each `agent.tool_use`, `agent.mcp_tool_use` and `agent.custom_tool_use` event holds two fields. `evaluated_permission` is the outcome: `"allow"`, `"ask"` or `"deny"`. `evaluation` is an object whose `type` names the policy behind that outcome. A paused call includes these fields:

```json
{
  "type": "agent.tool_use",
  "name": "bash",
  "evaluated_permission": "ask",
  "evaluation": {"type": "always_ask"}
}
```

On Amazon Bedrock, an `agent.custom_tool_use` event includes `evaluated_permission` only if one of the agent's custom tools sets a `permission_policy`. `evaluation` is missing when the agent names a tool that isn't enabled in the session, and on events recorded before the field was introduced.